**Structured outputs: fit and one-time cost**

Structured outputs is the Claude API feature that enforces an output shape defined by a schema. It fits cases where a free-text answer would come with a preamble or would need parsing. The cost is a wait while the schema compiles, paid once for any new schema and again for any changed one. A compiled schema doesn't stay cached indefinitely: it remains only for a while after its last use.